**My streamed Claude API replies sometimes keep going past my time budget. How can I cut one off at an exact moment in Python?**

Use a watchdog timer that closes the stream. Anthropic's latency optimization cookbook, written for the Python SDK, starts one inside the open stream, with `deadline` as a `time.perf_counter()` reading:

```python
left = max(0.0, deadline - time.perf_counter())
watchdog = threading.Timer(left, stream.close)
watchdog.start()
try:
    for event in stream:
        ...
    message = stream.get_final_message()
finally:
    watchdog.cancel()
if time.perf_counter() >= deadline:
    raise TimeoutError
```

At the deadline the connection closes and the loop ends with an error. The `finally` block cancels the timer, and the last check matters because the watchdog may have truncated the reply. One gap remains: a connection that goes completely silent can overrun the deadline. The cookbook also sets the request's `timeout` to the seconds remaining at send time, and such a connection ends once no data has arrived for that long.